**Q: Thinking is off on Claude Sonnet 4.6, and `temperature` 0.7 and `top_p` 0.9 are each in range. Why the 400?**

The pair is the problem. The Claude API rejects any request containing both `temperature` and `top_p`, even at their default values. This holds on Claude 4.7 and later models, Mythos Preview, Opus 4.6, Sonnet 4.6, Opus 4.5 and Haiku 4.5. Keep one and delete the other.

Where `top_k` is accepted, it can go with either. On API version `2023-06-01`, Claude Sonnet 4.6 without thinking takes this:

```json
{
  "model": "claude-sonnet-4-6",
  "temperature": 0.7,
  "top_k": 40
}
```

API version `2026-10-21` accepts none of the three fields.